**Q: Creating a workspace for Enterprise Frontier Safeguards now. We have no Legacy ZDR arrangement. I should tick the Enterprise Frontier Safeguards card during creation, yes?**

Leave it unselected. For an organization on Claude Platform on AWS without a Legacy Zero Data Retention (ZDR) arrangement, the workspace comes first: create it on the Workspaces page of the Claude Console without choosing the **Enterprise Frontier Safeguards** card. The card depends on your storage bucket, and you add the bucket after the workspace exists.

In the meantime, send no requests to the new workspace. Wait until you have turned on Enterprise Frontier Safeguards (EFS, a beta feature) for it. Selecting the card at creation time is the route for organizations that do have Legacy ZDR.